A developer writing a server-monitoring dashboard in Go wants a Claude Managed Agents agent to investigate alerts. Working from a colleague's TypeScript snippet, she types `client.beta.agents` in lowercase and finds nothing by that name. She also needs to know what the types for events are called.

The Anthropic Go SDK capitalizes both parts. Its beta Managed Agents API for agents is:

```go
client.Beta.Agents
```

There are no parentheses between the parts. The event types have names matching `BetaManagedAgents*`, so each one starts with `BetaManagedAgents`. She can search for that prefix in the `anthropics/anthropic-sdk-go` repository on GitHub to see the types and the method signatures. Managed Agents support in the Go SDK is beta.